Before his team adds anything to Claude, Dmitri, the operations lead at a travel agency, likes to write down what it contains and which server it talks to. This week the request is for an email and popup tool.

The Poptin plugin for Claude, listed in the Claude marketplace as "Email Marketing & Pop Ups - Poptin", has five parts. One is the Poptin connector, which connects to `mcp.popt.in`. The other four are skills, each covering one area of work:

- `analyze-poptin-performance`: reviewing popup and email campaign performance
- `manage-poptin-audiences`: segments, contact properties and subscription topics
- `manage-poptin-email-campaigns`: creating, sending and managing email campaigns
- `manage-poptin-popups`: inspecting and managing existing popups and embedded forms

Dmitri's note therefore records one connection address, `mcp.popt.in`, and four skill names.